On her first week at a consulting firm, Mei copied the proxy address from an onboarding note into `HTTPS_PROXY`, leaving out any username or password. When Claude tried to read an artifact, Claude Code answered:

```text
artifact content fetch failed (proxy refused the connection: HTTP 407)
```

A 407 here tells Mei that the proxy wants credentials and did not receive them. To fetch artifact content, Claude Code asks the proxy with a `CONNECT` request for a tunnel to `*.frame.claudeusercontent.com`, and the proxy turned that request down before anything reached the host. The remedy is basic authentication: Mei includes her credentials in the proxy URL that the proxy variable holds. She can then test the URL from the shell where she starts Claude Code, substituting her own proxy URL (and using `curl.exe` on Windows PowerShell):

```bash
curl -x http://proxy.example.com:8080 -I https://api.anthropic.com
```